Adding five hours for a worker who has 40 means sending 45, not 5, and the owner sees "40 → 45" before anything is written. The reason is that submitted values overwrite existing ones. A second precaution applies when the payroll's roster has not been materialized: an empty call goes first to fill it in, and the real write follows. Anthropic's payroll-prep skill, in the small-business plugin, gives both rules for Gusto's `update_payroll`.